**The Win32 flow for the Zoom Video SDK**

`CreateZoomVideoSDKObj()` opens the Win32 flow that the Zoom plugin's UI Integration Guide summarizes for the Zoom Video SDK. After creating the SDK object, the app initializes it with params, creates and registers a custom delegate for callbacks, and joins the session. Video begins when the user clicks the start-video control, and the SDK renders directly to the window handles (HWNDs).

```
1. CreateZoomVideoSDKObj()
2. Initialize SDK with params
3. Create & register CustomZoomDelegate
4. Join session
5. On IDC_START_VIDEO click:
   - startVideo() → transmit your camera
   - startVideoCanvasPreview(selfHwnd) → see yourself
   - subscribeWithView(remoteHwnd) → see others
6. SDK renders directly to HWNDs
```